Fifteen of 478 SWE-bench Pro problems have reference solutions that fail when the grading container has no network access, which leaves 463. One Claude model was graded under that condition in Anthropic's runs, while Claude Fable 5.1 and Claude Opus 5.5, set beside it, were graded with network access; only the problems are matched. Its costs are also estimates, metered from per-attempt token totals instead of request by request. That model is Claude Fable 5.2.